A crossword constructor's fact-checking tool verifies clues against a few reference sites. Its developer is about to swap `claude-opus-5-5` for `claude-haiku-4-5-20251001` and has started drafting a fallback filter in case the second model cannot be held to those sites.

The fallback is unnecessary. Web domain restrictions, set with `allowed_domains` or `blocked_domains` on `web_search` or `web_fetch`, support all models in every listed pairing of API and platform. That covers the Messages API (Available) on the Claude API, Claude Platform on AWS, Microsoft Foundry, and Claude Models on Google Cloud in both Anthropic managed and Google managed forms. It also covers Managed Agents (Beta, header `managed-agents-2026-04-01`) on the Claude API, Claude Platform on AWS, and Claude Models on Google Cloud (Anthropic managed).

The API and platform are what need checking. The developer changes the model and leaves the domain list as it is.